The computer toolset is a class in Anthropic's Python and TypeScript SDKs for computer use, where Claude operates a desktop through screenshots, clicks and typing. A developer subclasses it and writes one method for each action the task needs. The class then builds the toolset's `tools` entry for the Messages API request. It is in beta, and in Python it needs version 1.12.0 or later of the SDK.